**Q: Our repo is private, so committing the Claude API key to a config file is harmless, right? It would save everyone some setup.**

A: Keep it out of the repo. A Claude Developer API key is a secret, and there are three places it shouldn't go: source control, client-side code, and prompts. Store it in a secrets manager, and let your code receive it through the `ANTHROPIC_API_KEY` environment variable or, in the Python SDK, with `Anthropic(api_key=key_from_your_secrets_manager)`.

Rotate keys on a schedule as well. Whenever you think a key has leaked, disable or delete it on the API keys page of the Claude Console (`platform.claude.com/keys/api-keys`). Disabling can be undone later, while deleting is permanent.